Draft the X, escalate, get more facts, watch and wait, and something else are five default options offered to a lawyer at the end of a first-pass privilege log review. They are not fixed: Claude is told to treat them as a place to start and to tailor them to the results. Together they form the branches of the next-steps decision tree that ends privilege-log-review, a skill in the litigation-legal plugin of Anthropic's claude-for-legal GitHub repository.